**Production best practices for Claude content moderation**

Anthropic's best practices for content moderation in production with the Claude API number three. The first, providing clear feedback to users, means explaining why content was flagged and how to rephrase it. The second, analyzing moderated content, means tracking the types of flagged content to spot trends and areas for improvement. The third, continuously evaluating and improving, means assessing the system's performance regularly and refining it from the results. They apply at deployment, once a team is confident in the quality of its solution.